**Q: A colleague told me Anthropic's marketing team got a weekly report down from two days to two hours using Claude. Did I hear those numbers right?**

Those are the figures Anthropic gives. According to its on-demand webinar "Claude for Marketing Ops and Analytics", the company's marketing team rebuilt a weekly metrics report with Claude Cowork, and the report now takes two hours to put together where it used to take two days. The claim concerns that one weekly report. The speakers, Ian Chan (Marketing Operations & Analytics) and Annabel Custer (Campaign Operations), walk through how the report was rebuilt, and it is one of two workflows that the webinar teaches viewers to build.